An operations specialist at a small law office wants to see a full-length prompt built for his kind of work. A colleague in accounting asks whether there is anything for her field too.

Chapter 9 of the Bedrock Edition of Anthropic's Prompt Engineering Interactive Tutorial, titled Building Complex Prompts (Industry Use Cases), covers both fields. The table of contents lists its parts in this order:

- Complex Prompts from Scratch - Chatbot
- Complex Prompts for Legal Services
- Exercise: Complex Prompts for Financial Services
- Exercise: Complex Prompts for Coding
- Congratulations & Next Steps

The chatbot and legal services parts carry no exercise label, while financial services and coding are the two marked as exercises. He finds his subject in Complex Prompts for Legal Services, and his colleague gets hers as the financial services exercise. Chapter 9 belongs to the Advanced level of the course.